**What a written patch records about cause, tests and files**

Three details accompany each patch that the Claude Security plugin for Claude Code writes. There is a single line on root cause and effect, such as this one:

```json
"summary": "The export endpoint interpolated the user-supplied table name into SQL; the patch binds it against the allowlist of exportable tables instead."
```

There are the exact test commands the verifying agent ran, replaced by "none possible: …" where testing could not be done. Finally there is the verifier's `REVIEWED_PATHS` list in name-status form, for example `M src/export.py`. In `patches.json` these belong to `patch_written` units as `summary`, `tests_run` and `reviewed_paths`.